Priya runs IT for a logistics company on Claude Enterprise. Months ago she stopped staff from asking for a particular connector, and now the dispatch team has a real use for it. She wants people to be able to ask for it once more.

What stands in the way is a Connector Request Block, which keeps members from asking for one connector in the connector directory. The Delete Connector Request Block endpoint of the Claude API removes it:

```
DELETE /v1/organizations/connector_request_blocks/{directory_connector_id}
```

Each call handles one directory connector, named by its `mcpd_`-prefixed ID. Afterwards, members can ask for that connector again, but the call does not enable it. The endpoint belongs to the beta Connectors API for Claude Enterprise organizations. Priya needs an Admin API key with the `write:connector_requests` scope and the header `anthropic-beta: ce-connectors-2026-09-16`.